**Q: Can `ant` talk to Claude on Amazon Bedrock? What switches it over?**

It can, starting with version 2.15.0 of the Anthropic CLI (`ant`). Setting the `ANTHROPIC_BEDROCK_REGION` environment variable or passing the `--bedrock-region` flag selects Amazon Bedrock. Bedrock sits late in the CLI's first-match-wins credential order, just ahead of the active or default profile on disk. An API key, an auth token, a named profile, Workload Identity Federation variables, or settings for Claude Models on Google Cloud (Anthropic managed), Claude Platform on AWS or Microsoft Foundry would be matched first. Claude Platform on AWS is a separate step in that order, with its own settings.